A journalist preparing a piece on young software companies keeps hearing about a startup whose AI systems take on the tedious parts of building software, and she wants the basic facts before she writes. The company is Factory. According to Anthropic's Factory case study, it was founded in 2023, and its mission is to bring autonomy to software engineering. Factory builds AI-powered systems that it calls "Droids," which automate labor-intensive tasks throughout the software development lifecycle. Anthropic's Claude powers these Droids, so her summary can separate the two roles: Factory builds the Droids, and Claude is the AI that the case study says Factory uses to run them.